"Is my meal plan ready yet?" is the most common message sent to a nutrition app's chat. The backend keeps its own flag for each agent job, and that flag drifts out of date whenever the server restarts.

Claude Managed Agents (beta) lets the backend ask for the current state directly. In the Python SDK, retrieve the session and read its `status`:

```python
retrieved = client.beta.sessions.retrieve(session.id)
print(f"Status: {retrieved.status}")
```

The value is one of four. `running` means the agent is actively executing. `idle` means it is waiting for input, such as a user message or tool confirmation. `rescheduling` means a transient error occurred and is being retried automatically. `terminated` means the session ended through an unrecoverable error or archiving. Completed work leads to `idle`, not `terminated`. A session can also be `idle` while a workflow run is still open, so `idle` alone doesn't prove the meal plan is finished.